Rafael has a meeting number, a password and a token for acting on a user's behalf, but he is unsure where each goes in the C++ call that puts his bot into a Zoom meeting. The example in the Meeting SDK Bot (Linux) guide of the partner-built Zoom plugin (anthropics/knowledge-work-plugins) shows the layout.

```cpp
JoinParam joinParam;
joinParam.userType = SDK_UT_WITHOUT_LOGIN;

JoinParam4WithoutLogin& param = joinParam.param.withoutloginuserJoin;
param.meetingNumber = meetingNumber;
param.userName = botDisplayName.c_str();
param.psw = password.c_str();
param.app_privilege_token = obfToken.c_str();  // OBF token

SDKError err = meetingService->Join(joinParam);
```

The user type is `SDK_UT_WITHOUT_LOGIN`, and the details go into the `JoinParam4WithoutLogin` reached through `joinParam.param.withoutloginuserJoin`. The bot's display name goes in `userName` and the password in `psw`. The OBF ("on behalf of") token belongs in `app_privilege_token`. Finally, `Join` is called on `meetingService`, which is an `IMeetingService*`, and returns an `SDKError`.